# Design note: working folders, attachments and cloud connectors in Claude Cowork

Claude Cowork can get at files in several ways, and they do not carry the same abilities.

**The working folder.** A user adds a folder on their computer from the message box, and that choice is the most important one in setting up any new task, since the folder is where the work lives. Claude reads everything in it, including PDFs, PowerPoints, Excel files and Word docs. Finished outputs go back to the same location. Selecting the folder automatically grants read and write access, which covers opening, editing, creating and organizing files.

**Attachments.** The write access is what separates a folder from files attached to a message. With a folder, Claude does more than read the material, because it also saves completed work to that place.

**Cloud connectors.** A connector links Claude to an app such as cloud storage, and its abilities vary. Certain connectors only read and search. Others act on files: Google Drive can create, share, move and trash them, and M365 can create and update them when its write tools are on for the account. Each connector's description, shown when it is enabled, is the place to confirm.

**Consequence for folder choice.** Claude does not need the entire documents folder. It needs the one that contains the files for the task, scoped to a single project or stream of work. A folder for one client proposal, holding the source materials, related documents and the template, is the kind of context with which Cowork works best.